# Troubleshooting organization plugin marketplace sync on claude.ai

These entries cover adding and syncing a plugin marketplace, the Git repository that lists an organization's own plugins, in **Organization settings** on claude.ai.

**The repository doesn't appear in the Sync from GitHub dialog.**
The list covers private and internal repositories, and it accepts either a search or an `owner/repo` entry. If the repository is still absent, use the **Install the Claude GitHub App** link at the bottom of the list, or the install button there when the list has no repositories at all. Give the app access to the repository on GitHub and return to the dialog.

**The dialog says "The Claude GitHub App is not installed on" the repository.**
The app lacks access to that repository. Grant the Claude GitHub App access on GitHub, then try again.

**Last synced shows "Syncing..." right after Create.**
This is expected. The marketplace's page opens when you select **Create**, and the label stays until the first sync finishes.

**Pushes to the default branch don't sync the marketplace.**
Open the marketplace from **Marketplaces** in **Organization settings** and turn on **Sync automatically**. If you see **No webhook yet**, select **Configure webhook** and then **Enable webhook**.

**Claude didn't create the webhook for a GitLab marketplace.**
GitLab sync uses the access token in the organization's GitLab configuration, a public beta feature. Creating a webhook takes the Maintainer role together with either the `api` scope on a legacy token or **Webhook: Create and Delete** added to a fine-grained token. A token without those permissions doesn't rule out automatic sync, which begins after the marketplace's webhook is added in GitLab.